**Our finance team does more than expense claims. Am I right that the Payhawk plugin for Claude also reaches suppliers, POs and budgets?**

That's right. According to Payhawk's Claude marketplace listing, finance teams can manage suppliers and purchase orders through the plugin. They can also monitor three things: budgets, balances and upcoming payments. The wording differs between the two groups, since suppliers and purchase orders are managed while budgets, balances and upcoming payments are monitored. These capabilities sit alongside the plugin's month-end features, such as finding close blockers and recoding expenses. Payhawk, a spend management platform, says any action taken this way respects the organization's approval workflows, spend policies and roles.